**Q: The portal says "Setup isn't open for this organization yet." Does that mean Anthropic turned us down?**

No. On the Enterprise Frontier Safeguards (EFS, in beta) application page in Anthropic's Verification Portal, **Setup isn't open for this organization yet** means that you are approved, but this particular organization can't accept the terms. The next step is to click **Contact support**.

Compare that with the status **Approved** shown together with **Finish setup**. In that case, a company that applied from a vendor's link can go straight on to finish setup, either getting the data retention exemption or turning on EFS. Both statuses are approvals, and they differ in whether you continue to setup or go to support first.